A research lab's shared reading list has two empty slots, one labeled "safety report, Claude Fable 5" and one labeled "safety report, Claude Mythos 5." The developer who maintains the lab's literature search tool filled the first quickly and has spent an afternoon looking for a separate link to fill the second.

One link fills both slots. Anthropic's system card, the document that covers safety evaluations and deployment decisions, is shared by the two models and sits at https://www.anthropic.com/claude-fable-5-mythos-5-system-card. Both names appear in the address. Claude Mythos 5 is the same model as Claude Fable 5, with the same specifications and pricing, offered for defensive cybersecurity work to organizations verified through Anthropic's verification programs. The developer can merge the two slots into a single entry that names both Claude Fable 5 and Claude Mythos 5.